**KMS grants on the EFS verify, transcripts and review roles: identical?**

Nearly. All three roles for an Enterprise Frontier Safeguards (EFS) customer-held S3 bucket share this statement on `RetentionKey`, the KMS key that encrypts the bucket:

```yaml
- Sid: EncryptAndDecryptThroughS3
  Effect: Allow
  Action: ["kms:GenerateDataKey", "kms:Decrypt"]
  Resource: {"Fn::GetAtt": [RetentionKey, Arn]}
  Condition:
    StringEquals:
      kms:ViaService: {"Fn::Sub": "s3.${AWS::Region}.${AWS::URLSuffix}"}
```

The `kms:ViaService` condition means that those two actions are allowed only by way of S3 in the stack's region. The one difference is on the verify role, which has an extra statement, `DescribeBucketKey`, allowing `kms:DescribeKey` on the same key. The transcripts and review roles don't have that permission.